To learn which Zoom client version a Zoom App is on, which context it is running in and which APIs were unsupported after configuration, a developer can log fields from the configuration result, as the Zoom plugin for Claude shows:

```javascript
const config = await zoomSdk.config({...});
console.log('Client version:', config.clientVersion);
console.log('Running context:', config.runningContext);
console.log('Unsupported:', config.unsupportedApis);
```

The APIs that are supported come from a separate Zoom Apps SDK call, `getSupportedJsApis()`:

```javascript
const { supportedApis } = await zoomSdk.getSupportedJsApis();
```